**Q: Web fetch fails in Code sessions on some of our Claude for Government machines but not others. We block `*.anthropic.com` everywhere. Any idea?**

Compare the Claude Desktop versions on those machines. On versions earlier than 1.37937.0, web fetch in a Code session first sends the hostname of the requested page to `api.anthropic.com`. Where that host is blocked, the fetch fails, and your `*.anthropic.com` rule blocks it.

This dependency belongs to web fetch in Code sessions, the software development mode of Claude Desktop, on those earlier versions. Sign-in, configuration, and model inference in Claude for Government don't use hosts under `anthropic.com`, which is why the affected users can still sign in and get responses.